**Q: Will the clinical-trial-protocol skill add eligibility rules tailored to my particular disease or device, and what would those look like?**

It will. After the ten standard categories of inclusion criteria, Step 2 of Anthropic's clinical-trial-protocol skill in the anthropics/healthcare repository has a slot numbered 11-15, called Disease/Intervention-Specific Criteria. There Claude adds 3-5 criteria specific to the intervention and indication under study. The skill gives four examples: measurable disease per RECIST, specific symptom severity, no active CNS (central nervous system) metastases, and being a candidate for a specific procedure. The list ends with "etc.", so these are illustrations and not a closed set. The skill supports both medical device and drug trials, and the criteria Claude writes depend on the intervention and indication.